A prompt can be scheduled inside the current Claude Code session, either as a one-shot or on a recurring basis, and Claude sets this up with `CronCreate`. To show every session-scoped scheduled task that exists, Claude calls `CronList`. To cancel one of them, it uses the task's ID with `CronDelete`. All three tools deal with tasks whose scope is the session.